One customer's long kitchen-remodel thread on Claude Fable 5.2 cannot continue. A past message was altered, and each new request returns a 400 reading `Invalid signature in thinking block ... bound to a different conversation`. The developer wants to rescue the thread without losing the quotes and measurements in it.

The Claude API allows a one-time recovery called strip-and-retry. Remove the thinking block (Claude's earlier reasoning) that the error names, along with every thinking block after it, and send the request again. Text and tool calls stay in place.

One case needs a wider cut. If the history contains `role: "system"` messages, or two messages in a row with the same role, every thinking block must be removed. After the rescue, the app should stop editing history and keep the transcript append-only.